While writing an onboarding guide for new analysts, Mei wants a plain paragraph on what leaves their laptops when Claude works with local folders, and who is on the receiving end. She had assumed Google, because Google sends the bill.

Her company runs Claude Desktop on 3P with Claude Models on Google Cloud (Anthropic managed). Google Cloud handles billing, but Anthropic operates this inference provider, and users' conversations are sent to Anthropic.

In Claude Desktop 19.39161.1 or later, a session in the Claude tab in **Manual** mode asks that provider to review Claude's shell commands and the sub-agents that Claude starts. For this review, each request of such a session describes the session, with details such as folder paths and a user name. Mei's guide can state both points and add that no Claude Desktop setting turns the review off.